**Delays to budget for with your own encryption key**

*Q: Building a rollout timeline for a customer-managed key on Claude Platform. I've assumed on and off are both instant. Fair?*

Neither is. At the start, a customer-managed key (the key you hold in AWS KMS, Google Cloud KMS, or Azure Key Vault) can need up to a day to take effect on a workspace that is already serving traffic. Schedule the attachment before the workspace receives its first requests. At the other end, once the key has taken effect, revoking or disabling it makes requests to the workspace fail, but the failures can begin as much as an hour later, and calls may keep succeeding until then. Put "up to one day" on late attachment and "up to one hour" on revocation.